**Q: One of our teams builds on Claude Console and another is on Claude Enterprise. Do I need a different tool for each to watch token consumption and what it costs?**

A: The same API handles both. The Usage and Cost Analytics API tracks an organization's token usage and costs, and it serves Claude Console organizations as well as Claude Enterprise organizations.

It is distinct from Anthropic's two product analytics APIs: the Claude Code Analytics API, which reports daily Claude Code productivity metrics, and the Claude Enterprise Analytics API, which reports engagement, adoption, and cost across Claude products. When the question is how many tokens were used and what they cost, start with the Usage and Cost Analytics API. On the Claude Enterprise side, an Analytics API key (created in claude.ai, with the `read:analytics` scope) works with it.